A value like `//iam.googleapis.com/projects/123456789/locations/global/workloadIdentityPools/claude/providers/agents`, a workload identity provider's full resource name, is what a Claude Tag identity token bound for Google Cloud gives as its destination. A token bound for AWS gives `sts.amazonaws.com`, identical for all organizations. One bound for a gateway you run gives the registered HTTPS address, like `https://gateway.example.com`, which the console lowercases and accepts only as a bare host on the standard port. In each case the value sits in the token's audience claim, `aud`.